On Linux, or anywhere else the OS identity broker isn't available, Entra sign-in to a managed MCP server in Claude Desktop on 3P falls back to the system browser even if the broker was chosen. For the broker to be used, the tenant must be commercial or GCC (other tenants do not set `tenantId`), the device Entra-registered, Company Portal present on macOS, and the broker redirect URIs listed in the app registration. The `managedMcpServers` entry then sets `tenantId`, `clientId` and `scope` alongside `oauth.authFlow` with the value `broker`.